# Migration tickets: a data-cleaning agent moves to Claude Managed Agents

A Python team runs a Claude Agent SDK agent that tidies CSV exports on a laptop and calls an MCP server for customer records. The tickets below move it to Claude Managed Agents (beta, header `managed-agents-2026-04-01`), where Anthropic hosts the agent and each run is a session with its own sandbox.

**Ticket 1: Create the environment.** Sessions take an `environment_id`, so an environment must exist first. It is created a single time and reused by later sessions, as the agent is.

```python
environment = client.beta.environments.create(
    name="cleaning-env",
    config={
        "type": "cloud",
        "networking": {"type": "limited", "allow_package_managers": True},
    },
)
```

**Ticket 2: Switch the built-in tools.** Today the built-in tools execute in the team's process and touch the laptop's filesystem. Adding `{"type": "agent_toolset_20260401"}` to the agent's `tools` list provides the same tools, but they run inside the session sandbox and act on `/workspace`.

**Ticket 3: Deliver the input files.** The current code sets `cwd` to the exports folder and lists a reference folder in `add_dirs` (`additionalDirectories` in TypeScript). Both options point at local paths. Their replacement is to upload or mount the files as session resources: upload them through the Files API and mount them as `resources`.

**Ticket 4: Split the MCP configuration.** The SDK's `mcp_servers` option (`mcpServers` in TypeScript) configures and authenticates the records server in one place. Managed Agents separates those jobs. The server declaration belongs on the agent, and the credentials are provided through a vault on the session.

**Acceptance check.** A session created from the agent and the environment reads the mounted exports, edits files under `/workspace`, and reaches the records server with credentials from the vault.